**How to ask about files and then follow up, using the Anthropic Rust SDK**

This procedure sends Claude several images and a document in one message, then continues the conversation. It uses the Anthropic Rust SDK, which is in beta.

**1. Build the media blocks.** Images and documents can be created from four kinds of input: bytes, a URL, base64 data, or an uploaded file, which is named by its file ID.

**2. Put them in one user message.** `MessageParam::user` accepts an array. Convert every `ImageBlockParam` and `DocumentBlockParam` with `.into()`, and add the question through `ContentBlockParam::text`.

```rust
let chart = tokio::fs::read("chart.png").await?;
let question = MessageParam::user([
    ImageBlockParam::from_bytes(chart, Base64ImageSourceMediaType::Png).into(),
    ImageBlockParam::from_url("https://example.com/photo.jpg").into(),
    ImageBlockParam::from_base64("iVBORw0KGgo=", Base64ImageSourceMediaType::Png).into(),
    DocumentBlockParam::from_file_id("file_abc123").into(),
    ContentBlockParam::text("How do these compare?"),
]);
```

Here `from_bytes` and `from_base64` take a media type as a second argument, whereas `from_url` and `from_file_id` take a single value.

**3. Build the request and send it by reference.** Writing `&params` leaves the parameters available for the next turn.

```rust
let params = MessageCreateParams::builder()
    .model(Model::ClaudeOpus5_6)
    .max_tokens(1024)
    .messages([question])
    .build();
let reply = client.messages().create(&params).await?;
println!("{}", reply.text());
```

**4. Extend the conversation.** Append Claude's reply first and the new user message second, both with `add_message`, and call `create` again:

```rust
let params = params
    .add_message(reply)
    .add_message(MessageParam::user("Tell me more."));
let reply = client.messages().create(&params).await?;
```

The second request carries the original message with its files, the first reply and the follow-up.